**Q: I'm defining FHIR resources as Pydantic v2 models. I think the fixed resourceType should be a Literal type now and not const=True. Is that what Anthropic's FHIR skill recommends?**

It is. For Pydantic v2 models, the `fhir-developer-skill` in the anthropics/healthcare repository says to use `Literal`, not `const=True`. Its Patient example applies `Literal` twice: once to fix `resourceType` to "Patient", and once to restrict `gender` to its four allowed values, with `None` as the default because Patient has no required fields.

```python
from typing import Literal
from pydantic import BaseModel

class Patient(BaseModel):
    resourceType: Literal["Patient"] = "Patient"
    id: str | None = None
    gender: Literal["male", "female", "other", "unknown"] | None = None
```